A support technician at a game studio takes a call from an engineer who can't continue an earlier conversation on the render server. The engineer reads out the message `A check on the host didn't finish.`

This error appears in a Claude Desktop SSH remote session when a saved Claude Code session selected with `/resume` fails to resume. Its details read:

```text
Claude Code wasn't started, because a check on the host didn't finish.
```

The technician's first step is to have the engineer try again. If the message returns, the next step depends on the host's setup. Some hosts have a launcher, which the host's managed settings name and through which Claude Code is started. When the message comes back and the host has one, the technician checks the launcher.